A quantitative trader is drafting a test suite for AI models and wonders whether any of them cope with more than looking up facts. He also wants a model to reason about concepts, trace a bad result back to its cause, and weigh likely outcomes.

Those four categories match a report from a customer quoted on Anthropic's Claude for financial services page. That customer said Claude Fable 5 "aced our trading-analysis evaluations nearly across the board: factual lookup, conceptual reasoning, root-cause analysis, expected-value analysis," and added, "We haven't seen this kind of performance before." The wording is "nearly" across the board, so the claim stops short of a clean sweep. The evaluations were the customer's own, and the result belongs to Claude Fable 5 specifically.